**From symptom to reason code when reasoning is dropped**

Ask what changed between the turn that produced a `thinking` block and the Claude API request that lost it. If the conversation moved to a model unable to read the producer's blocks, such as Claude Fable 5.1 to Claude Opus 5, the drop reads `model_binding_mismatch`. If earlier conversation was edited and `prefix_mismatch_behavior` was set to `"drop_block"`, expect `prefix_binding_mismatch`. If the sender of a Claude Sonnet 5.5 block is an account that did not produce it and has no link to the one that did, the code is `organization_binding_mismatch`.